**Three likely causes behind one Zoom Video SDK transfer symptom**

An attach attempted too early during stream readiness, an event listener race while rejoining from the waiting session to the main one, and an advisor whose `bVideoOn` flag is false because no video is being published can each lead to the same result. In custom waiting-room to main-session transfers built on the Zoom Video SDK for web, the Zoom plugin's guide lists them as the likely reasons a customer reaches the main session yet never sees the advisor's video.